`traces.max_content_bytes` is a read-only Number in the `anthropic_beta_telemetry_destination` data source of the Anthropic Terraform provider. It gives the most bytes of content that one exported span can contain. When it is `null`, only the API's own maximum applies. Content longer than the limit is shortened by the API to this size before the span is delivered to the OpenTelemetry destination.